**Q: I typed "a launch brief" into Claude Docs. Is that enough, or should I be giving it more?**

Give it more. A good Claude Docs request states three things: what the doc is for, who will read it, and what it should cover. Compare your version with this one: "A two-page launch brief for our sales team covering pricing, timing, and the top three customer questions." The longer request names the audience and the topics, and it gets you further than "a launch brief."

Add a pointer to the material as well. If the content lives somewhere specific, name the file or connected app Claude should use.